Late one evening, the developer of a recipe-planning assistant sits in claude.ai asking Claude Opus 5.5 to recite its own instructions. She pastes fragments of the replies into a notes file, hoping to piece together what the model is told before a chat begins.

She can stop guessing, because Anthropic publishes that text. A system prompt is the set of instructions given to a model ahead of the conversation. The one that Claude Opus 5.5 uses on claude.ai and in the Claude apps appears in the Claude Platform release notes at this address:

https://platform.claude.com/docs/en/release-notes/system-prompts/claude-opus-5-5

The page is specific to Claude Opus 5.5 (`claude-opus-5-5` on the Claude API), and its scope is claude.ai and the Claude apps. Claude Opus 5.5 is a legacy model that is still available, and Claude Opus 5.6 is the current Opus model.